**Decision guide: which Lusha Talent Sourcing skill fits the request?**

The Lusha Talent Sourcing plugin for Claude comes with three skills, named keep-a-list-live, leadership-change-sourcing and source-movable-talent. In the plugin's marketplace listing on claude.com, each skill has a stated job and a description of when to use it. The three questions below sort a request by its starting point.

**Does the request start from an open position?** The matching skill is source-movable-talent, whose job is to source talent for an open position. The listing names several cues for it: the user describes a position they are hiring for, pastes a job description, or asks who is out there or available for a role.

**Does the request start from a change in senior leadership?** That case belongs to leadership-change-sourcing. This skill finds people whose position changed because a senior leader above them left or was replaced. A question about who is in play after a leadership change points to it, and so does a question about executive departures.

**Does the request start from a candidate list that is already saved?** Here the listing points to keep-a-list-live, which reports what changed on a saved candidate list and works the list. It applies when the user asks what has changed, asks to refresh or update a list, or asks whether anyone has moved or been promoted.

Two of these skills deal with change, but in different scopes. The keep-a-list-live skill covers changes on a saved list, while leadership-change-sourcing covers changes caused by a senior leader's departure or replacement.